After writing a new convenience feature that users of the `anthropic` gem will call directly, a startup's Ruby developer asks what else has to ship so that people can learn to use it.

CLAUDE.md, the contributor guide of anthropics/anthropic-sdk-ruby, says new user-facing helpers usually come with two companions: an example and a section in `helpers.md`. They use a current public model id, as the neighbouring examples do, so he checks the scripts beside his own before choosing one.

He won't find the rest of the user documentation in the repository. Everything beyond `helpers.md` lives outside it, and the guide points to CONTRIBUTING.md on this. Because he can't update those pages in the same change, the guide asks him to say in the pull request what needs documenting.